# How to Investigate a Slow StoreConnect Page with StoreConnect Agent Skills

The StoreConnect Agent Skills plugin in the Claude marketplace has one skill devoted to the speed of StoreConnect's Liquid templates, and two other parts that apply to the same pages. The steps below show one way to combine them.

1. **Instrument the template.** The `storeconnect-debug-performance` skill is for instrumenting and speeding up StoreConnect Liquid. The tools it covers are the web Console, the debug tag and the timer tag, and it also covers introspection of drops and records.

2. **Consider caching, collections and pagination.** The same skill deals with how cache keys are designed and invalidated, and with what collections and pagination cost.

3. **Revise the template logic.** Writing that logic and reading record data are the subject of `storeconnect-liquid`. It covers Drops and their exact attributes, search pages, and the `{% query %}`, `{% cache %}`, `{% component %}`, `{% paginate %}` and `{% update %}` tags. Caching and pagination thus appear in both skills: as tags in `storeconnect-liquid`, and as matters of design and cost in `storeconnect-debug-performance`.

4. **Audit the page.** The review command examines one theme path, one template or one page URL:

```
/sc-theme-review
```

The findings it returns are ranked and verified. The catalog of checks and the rubric for severity are in the `storeconnect-theme-review` skill, which the command's description says to load for those details.